Where does the speedup come from when a coding agent stops forcing its lead to pause for subagents? It comes from a share of the runs, namely those in which the lead picks up other work while delegated tasks proceed. In many other runs the lead waits regardless, which is expected behavior for Claude Fable 5.1 in this design. The benefit of letting the lead keep working therefore shows up as a reduced average completion time on coding tasks.